# How to Map Server Requirements to MCP Data Layer Features

Planning a Model Context Protocol (MCP) server starts with matching each requirement to a feature of the data layer. The data layer is MCP's JSON-RPC 2.0 based exchange protocol. It fixes message structure and semantics for client-server communication, and it includes discovery as well as core primitives such as tools, resources, prompts and notifications.

1. **List what the server provides.** These are server features, and three kinds of need map to three primitives. An action for the AI to take becomes a tool. Context data becomes a resource. An interaction template becomes a prompt.

2. **Mark the points where the server needs an answer from a person.** Client features cover this case, because they enable an MCP server to elicit input from the user.

3. **Find anything that changes or takes a long time.** Utility features apply here. Notifications deliver real-time updates, and progress tracking reports on long-running operations.

4. **Account for how clients learn about the server.** In the 2026-07-28 version of MCP, a client sends the `server/discover` request to query the server's supported protocol versions, its capabilities and its identity.

Consider a server for a build system. Starting a build is an action, so it is a tool. The build log is context data, so it is a resource. A reusable template for summarizing a failed build is a prompt. Asking the user which branch to build relies on client features, and reporting how far a lengthy build has advanced uses progress tracking.